**More keys will not speed up the backfill**

A consulting firm is loading months of Claude Enterprise adoption history into its business intelligence tool. The developer plans to split the job among three workers, each with its own key, hoping to triple the pace. An hourly cost monitor already calls the same service.

Extra keys add no capacity. Rate limits on the Claude Enterprise Analytics API apply at the organization level, with a default of 60 requests per minute across all of the API's endpoints. The three workers and the cost monitor draw on that single allowance, whichever key or endpoint each one uses.

A workable design puts one shared throttle in front of all callers, so that their combined traffic stays within 60 requests per minute. If that pace is too slow for the firm's use case, it can contact its Anthropic account team to discuss adjusting the limit.